**Can my controller see the variance commentary Claude drafted, or do I have to export it?**

*I'm new to using Claude for month-end work. It wrote our variance commentary as a doc. Is that already visible to my finance team, or do I need to copy it somewhere else so we can edit it together?*

You can keep it where it is. Claude Docs lets you share the commentary and edit it with your team directly inside Claude. The doc starts out private, though: nobody else can open it until you share it. Your controller and colleagues won't see the draft just because it exists, so you decide when it's ready and who gets access.